**Every call in my Claude Managed Agents session shows up as its own OpenTelemetry trace. How do I get a single tree?**

Give the calls a common parent. An SDK call made outside any parent span lands in a separate trace, which is what happens to `agents.create` and `environments.create` when you run them bare. Wrap the session in one span of your own, as a web handler or queue consumer would, and tag it with the session ID. In Python, with `tracer` as your OpenTelemetry tracer and `BETAS` as your beta list:

```python
with tracer.start_as_current_span("handle_ticket") as span:
    session = client.beta.sessions.create(
        agent=agent.id,
        environment_id=environment.id,
        title="OTel cookbook demo",
        betas=BETAS,
    )
    span.set_attribute("anthropic.session.id", session.id)
    # stream events, run local tools, and send results here
```

SDK requests and your local tool spans inside the block nest under `handle_ticket`. Tracing is in beta, so attribute names can change.